The `/matter-intake` skill in the litigation-legal plugin of Anthropic's claude-for-legal repository sets a limit on its own conflicts step. By its own statement, the step is not about the skill deciding whether a conflict exists, since "that's the user's/firm's judgment." Its purpose is narrower: making sure that the conflicts check happened and that the matter's record reflects it.